The message `No entries at this offset` from a Claude Code search doesn't mean the pattern failed: matches exist, but the `offset` parameter went beyond the last one. It comes from the Grep tool's `content` mode, which shows matching lines with their file and line number. Two other modes exist. For just the paths of matching files, Grep uses `files_with_matches`, its default. For per-file tallies of matching lines plus an overall total, it uses `count`, which tallies matches instead when a `multiline` pattern can match a line break.